A museum's digital team is building an audio-guide script generator. A curator only needs to try prompts, two developers need keys, and a project lead has to manage the people involved. One developer should also have less authority in production than in staging.

Workspace roles on Claude Platform fit this. A workspace separates API usage by project, environment, or team, and a member can hold a different role in each one:

| Role | Permissions |
| --- | --- |
| Workspace User | Use playground only |
| Workspace Limited Developer | Create and manage API keys, use the API, with some limits in the Claude Console |
| Workspace Developer | Create and manage API keys, use the API |
| Workspace Admin | Manage workspace settings and members |
| Workspace Billing | View workspace billing information |

The curator becomes a Workspace User and the lead a Workspace Admin. The developer can be a Workspace Developer in staging and a Workspace User in production. Workspace Billing is inherited from the organization billing role.